**`formatAlert` and `formatPeriod`**

`formatAlert` and `formatPeriod` are helper functions in the example Model Context Protocol (MCP) weather server for the TypeScript MCP SDK 2.0.0 or higher. They turn structured alert and forecast data into text for the model to read. Each one builds labeled lines and joins them with `"\n"`. `Alert` is the type of one alert, derived from the `get_alerts` output schema.

```typescript
function formatAlert(alert: Alert): string {
  return [
    `Event: ${alert.event}`,
    `Area: ${alert.area}`,
    `Severity: ${alert.severity}`,
    `Description: ${alert.description}`,
    `Instructions: ${alert.instructions}`,
  ].join("\n");
}
```